**Worked Example: A Lawyer Sets Up and Adjusts Legal Builder Hub**

This example follows a hypothetical lawyer using Legal Builder Hub, a plugin in the Claude marketplace for finding, evaluating, and installing community legal skills. The plugin's listing states that nothing reaches the user's environment before a security review gate.

*Getting started.* The lawyer begins with cold-start-interview. This skill conducts a practice-profile interview, asking what kind of lawyer she is. It then recommends a starter pack of community legal skills and installs that pack. The skill's own description presents this interview as the cold start for the whole ecosystem.

*Changing one setting.* Some time later she wants the hub to watch a different set of registries, the places it searches for community skills. Repeating the entire interview is unnecessary. The customize skill offers guided customization of her Legal Builder Hub profile and lets her change a single thing. Watched registries are among the items it adjusts, as are the practice profile and the installed starter pack, so she would use the same skill if her practice changed or she wanted a different pack.

*Quieting a skill.* One of the community skills she installed through the hub is not wanted for now, though she expects to need it again. She says "disable [skill]", putting the skill's name in place of the bracketed word. The disable skill turns that community skill off and leaves its files in place. It is intended for this kind of temporary silencing, and also for the case where a user wants a skill's hooks to stop firing.